**Summarizing a file without uploading it**

No upload and no file ID are needed when a file's contents are already plain text. A Python script can open the file, read it into a string, and send that string to the Claude Messages API alongside the request for a summary, then walk through `response.content` to print the answer. The string and the instruction travel inline in an ordinary `{"type": "text", "text": ...}` block.

```python
client = anthropic.Anthropic()

with open("document.txt") as f:
    text_content = f.read()

prompt = f"Here's the document content:\n\n{text_content}\n\nPlease summarize this document."

response = client.messages.create(
    model="claude-opus-5-6",
    max_tokens=1024,
    messages=[{"role": "user", "content": [{"type": "text", "text": prompt}]}],
)

for block in response.content:
    if block.type == "text":
        print(block.text)
```